**How to choose IAM actions for an environment worker on Claude Platform on AWS**

An environment on Claude Platform on AWS exposes work routes under `/v1/environments/{id}/work`. This how-to works out the IAM actions, all prefixed with `aws-external-anthropic:`, for a process that handles that work and also talks to sessions.

1. **Grant `ProcessEnvironmentWork` for handling work.** This action authorizes `GET /v1/environments/{id}/work/poll` and `POST /v1/environments/{id}/work/{work_id}`. It also authorizes the three `POST` routes below a work ID: `/ack`, `/heartbeat` and `/stop`. Polling uses the `GET` method, yet `GetEnvironment` does not allow it.
2. **Add `GetEnvironment` for inspecting work.** Three read routes belong to it: `GET /v1/environments/{id}/work`, `GET /v1/environments/{id}/work/{work_id}` and `GET /v1/environments/{id}/work/stats`.
3. **Add `GetSession` if the process reads sessions.** With it the process can fetch or stream events (`/events`, `/events/stream`), view `/resources` and `/resources/{id}`, and read `/threads`, `/threads/{id}`, `/threads/{id}/events` and `/threads/{id}/stream`, all under `/v1/sessions/{id}`.
4. **Add `UpdateSession` if it writes to sessions.** Posting to `/v1/sessions/{id}/events` needs this action. The same grant also permits posting to the session's `/resources`, changing or deleting `/resources/{id}`, and archiving a thread through `POST /v1/sessions/{id}/threads/{id}/archive`.

AWS supplies a managed policy that contains these four actions, `AnthropicSelfHostedEnvironmentAccess`. It additionally grants `GetSkill` and `CallWithBearerToken`, and it applies to `Resource: "*"`.

To trace the worker's calls afterwards, look at CloudTrail Data events. Every environment route, work routes included, and every session route named above is recorded under that event type.